**Putting a billing link on an account page**

To show "Link your Claude organization" on an account page, a developer edits two spots. At the position where customers should see the control goes the markup, with an `href` that points to the back end route that starts the approval. The page's `<head>` receives the styles, or the style sheet does when inline styles are forbidden by policy. In Claude Platform OAuth, currently in beta, these two pieces are the sample `<a class="claude-button">` element and the Button CSS `<style>` block.

```html
<a class="claude-button" href="/claude/billing/link">
  <!-- Claude logo SVG -->
  Link your Claude organization
</a>
```